`iss` is the issuer claim inside a JWT-SVID, the short-lived identity token that Idira Secure Workload Access (SWA) gives a workload. For Workload Identity Federation with the Claude API, its value should be the issuer URL you registered. When an exchange fails with `jwt_issuer_mismatch`, read `iss` and confirm that it is your SWA trust domain's issuer URL. Under that condition, set the federation issuer's `issuer_url` to exactly the same value, keeping a trailing slash if `iss` has one.